**Q: A contractor just finished their project with us, and we call Claude on a cloud platform. Where do I cut off their ability to use it? I was about to hunt through a Claude member list.**

Go to your cloud account instead. When a team uses Claude on a cloud platform, the access controls of its cloud account determine who can use Claude. Identity and access management (IAM) is one example of such controls. Removing the contractor's access to Claude therefore means changing what your cloud account allows them to do, and granting access to a new hire happens in the same place.

For details on your provider, see that platform's own page. The Claude API overview page lists those pages under "Claude API versus cloud platforms."